Visualizing RL model performance meant building React applications for Anthropic data scientists who lacked fluency in TypeScript. Their approach was one-shot prompting in a sandbox environment, and because the task was simple, an insufficient first prompt was just adjusted slightly and run again. Anthropic's article of July 24, 2025 reported that they produced entire applications this way using Claude Code.